Two dental practices merge, and the appointment-reminder app they use is asked to charge Claude usage to the surviving practice's Claude organization. The developer sends the office manager a fresh approval link, but the page lists only the old organization, with no way to pick another.

That is how Linked billing works on Claude Platform. Linked billing ties a customer's Claude organization to the user profile you created for them, through a record called a connection. Until you unlink, the approval page offers only the organization that's already linked. To bill through a different Claude organization of theirs, unlink the customer and then link them again.

Linked billing belongs to Claude Platform OAuth, a Beta Service. Its endpoints, parameters, and behavior can change during the beta, and it might not be suitable for production use.